`claude mcp add` is the middle step of three when adding an MCP (Model Context Protocol) server to Claude Code. First, stop any Claude Code session that is running. Second, run the command with a server name and the server's start command:

```bash
claude mcp add documents uv run main.py
```

Third, restart Claude Code. On restart, Claude Code connects to the newly added server automatically.